Rafael operates an internal proxy that Claude Code model requests pass through, and every request looks anonymous in its logs. He has been matching timestamps against a shift calendar to guess which developer made which call.

Claude apps gateway has a setting for this. When `forward_user_identity` is turned on, the gateway sends the developer's email and IdP subject as headers to your proxy. The IdP is the identity provider that developers sign in with, and the subject is the `sub` value it issues.

Apart from that option, identity data (email, groups, and sub) flows from the IdP through the gateway to the Claude Code CLI. The CLI stamps it on OTLP exports, so Rafael's telemetry collector already receives it with the exported data. The gateway never sends identity data to Anthropic.